**Briefing: questions and answers on adopting the IP Counsel Plugin**

*What is it?* The IP Counsel Plugin, `ip-legal`, is published in Anthropic's claude-for-legal GitHub repository. It covers trademark, copyright, patent, trade secret and open source practice.

*What work does it take on?* It tracks registrations and renewal deadlines, checks open source license compliance and reviews IP clauses in agreements. It runs first-pass trademark clearance and freedom-to-operate (FTO) triage. It also drafts and triages cease-and-desist (C&D) letters and DMCA takedowns, for sending as well as responding.

*Who is it meant for?* In-house IP counsel use it for enforcement decisions, clause review, portfolio oversight and FTO triage. IP paralegals or specialists use it for portfolio and renewal tracking, clearance first passes and matter intake. Brand protection managers handle cease-and-desists, DMCA takedowns and watch-service follow-up. Trademark and copyright prosecutors get clearance, clause review and portfolio maintenance, but not patent claim drafting. Law firm IP associates get per-client matter workspaces, clearance and FTO triage, and clause review. Legal ops staff managing a portfolio get the registration tracker, renewal deadlines and open source (OSS) compliance checks.

*What if a team practices only some of those areas?* Setup asks early which areas apply, with "all" as an option, and skips questions on the rest. Multiple areas can be configured in parallel. When pasted material doesn't make the area obvious, the skill asks.

*How long does setup take, and what should be on hand?* The conversational cold-start interview, run or re-run with `/ip-legal:cold-start-interview`, lasts ten to fifteen minutes. It covers practice area mix, jurisdiction footprint, enforcement posture, approval matrix and escalation triggers. It then requests any portfolio list, brand guidelines, C&D templates, enforcement playbook and OSS policy the user has, so it can extract details and spare the user re-typing.